**Does the grading step in a Claude Managed Agents outcome share a context window with the agent doing the work?**

It doesn't. An outcome, in the Managed Agents beta, is a goal plus a rubric that the harness works toward by iterating, grading and revising. The scoring belongs to a separate grader that runs in its own independent context window, so the working agent is never the judge of its own output. After each iteration the grader scores the artifact against your rubric and passes the gaps back to the agent, criterion by criterion. If a rubric for a spreadsheet lists six criteria and two are unmet, the agent hears about those specific gaps and can address them in its next revision.